A developer at a tutoring marketplace has been asked to build an admin screen where staff can look up a school, change its details, or remove it. The schools already exist on Claude Platform as user profiles, the records a platform creates to represent its end customers. Her first question is what the screen's backend needs to hold before it can do any of this.

Two things are required to check enforcement on a user profile, update it, or delete it. One is the profile's ID, which starts with `uprof_` and is the value she stored when the profile was created. The other is credentials for the organization that created the profile, and she should use the same ones the profile was created with. Her backend therefore keeps each school's `uprof_` ID next to its own school record and makes the management calls with those credentials.